**Q: I have `DEBUG=express:*` exported for my Node app. Will that flip Claude Code into debug mode? And where do its logs go when I do want them?**

It won't. Claude Code enables debug mode only when `DEBUG` holds one of four truthy values: `1`, `true`, `yes`, or `on`. Namespace patterns meant for other tools, such as `express:*`, don't trigger it.

When you do want debugging, set `DEBUG=1`, which is equivalent to launching with the `--debug` flag:

```bash
export DEBUG=1
claude
```

Claude Code writes the debug log to `~/.claude/debug/<session-id>.txt`. If you'd like the logs somewhere else, set `CLAUDE_CODE_DEBUG_LOGS_DIR`, and they are written to the path that variable specifies.